# How to move a 1M-context workload off Claude Sonnet 4.5 or Claude Sonnet 4

Claude Sonnet 4.5 and Claude Sonnet 4 offered a 1M token context window only as a beta, switched on by the `context-1m-2025-08-07` beta header. Anthropic announced on March 30, 2026 that this beta would end on April 30, 2026, and retired it on that date. The header now does nothing on those two models, and a request larger than their standard 200k-token window returns an error. These steps restore long-context processing on the Claude API.

1. **Change the model.** Pick Claude Sonnet 4.6 or Claude Opus 4.6. On both, the 1M token window left beta on March 13, 2026 and is billed at standard pricing.

2. **Remove the header.** Neither Claude Sonnet 4.6 nor Claude Opus 4.6 needs a beta header for long input. A request above 200k tokens works automatically.

3. **Delete any separate long-context throttle settings.** Dedicated rate limits for 1M requests were removed for all supported models on March 13, 2026. Your standard account limits govern requests of every context length, so plan a 50k-token call and an 800k-token call against the same limits.

4. **Revisit how you split documents.** With the 1M token window, one request can carry up to 600 images or PDF pages. The limit was 100 before March 13, 2026, so code that cuts files into 100-page pieces can send larger pieces.

5. **Test with a large input.** Send a request of more than 200k tokens to the new model, without the old header, and confirm that it succeeds.